**Correcting a typo in turn one of a long chat**

A chat application on Claude Sonnet 5.6 lets a user fix a typo in the opening message, then resends the conversation with Claude's earlier `thinking` blocks still in it. The Claude API answers with a 400, because those blocks were produced when the opening message read differently. Replacing the system prompt or changing the list of tools would have the same effect. As long as the application's request-building code, its harness, rewrites what came before, the failure can return, so the lasting remedy is to leave history unedited. The mechanism is the history-editing check on preserved thinking.